**Is there a way to get Claude working with Zoho Sign for e-signatures?**

Yes. Zoho Sign is listed as a connector in the Claude marketplace, and you can add it to Claude from that listing. It is built on the Zoho Sign MCP Server. According to the listing, that server lets AI assistants manage electronic signatures and document signing workflows using natural language. You describe the signing task in ordinary words, and the assistant carries it out through the connector. The marketplace entry is titled simply "Zoho Sign" and includes an "Add to Claude" option.